A home-nursing agency's visit planner worked until a developer let Claude run calculations on mileage data. In the agency's Claude API organization, which has HIPAA readiness enabled, the new requests come back like this:

```json
{
  "type": "error",
  "error": {
    "type": "invalid_request_error",
    "message": "The requested features are not available for HIPAA-configured organizations: code_execution."
  }
}
```

This `400` means that the request includes features that aren't eligible under HIPAA readiness, and the message names the ones the API refused, here `code_execution`. The direct fix is to remove the named features from the request and retry.

If the mileage job needs `code_execution` and doesn't require HIPAA readiness, it can run in a separate organization, since HIPAA readiness is enforced at the organization level. The error isn't a complete check: a request that succeeds isn't proof that the Business Associate Agreement (BAA) covers it.